Zoom chose to integrate Claude into Zoom AI Companion, its AI assistant, because of Claude's accuracy, quality and safety features, according to Anthropic's case study. The study says these qualities align with Zoom's commitment to responsible AI. It adds that Anthropic's focus on safety and human-driven development resonated with the way Zoom approaches responsible AI.